An IT administrator at a regional chain of gyms receives a request from the marketing team, who want to add a tool to Claude for studying their web traffic and ad results. Before approving it, he asks whether anyone has confirmed who the developer is.

The tool is Flai Google, a free, open-source plugin made by FlaiData for Google Analytics and Google Ads analysis. Its listing in the Claude marketplace has a field called "Developer tier," and the value shown for Flai Google is Verified. The listing explains the term this way: "Verified plugins come from developers whose identity Anthropic has verified." That sentence answers his question, since it says Anthropic has verified the identity of the developer. He can confirm it by opening the Flai Google listing, reading the Developer tier field, and following the "Learn more" link beside the explanation.